**Q: Do I authenticate the Claude API's customer unlink call with my app's client assertion? A shell example would help.**

No, client authentication is for the revocation request to `auth.claude.com`. The unlink endpoint for Linked billing, part of the Claude Platform OAuth beta, takes your operator service account's access token as a bearer token. In this cURL call, `ANTHROPIC_AUTH_TOKEN` holds that token:

```bash
curl https://api.anthropic.com/v1/user_profiles/uprof_01HV9Z/unlink \
  -H "authorization: Bearer $ANTHROPIC_AUTH_TOKEN" \
  -H "anthropic-version: 2026-10-21" \
  -H "anthropic-beta: user-profiles-search-2026-08-30" \
  -H "content-type: application/json" \
  -d '{"oauth_app_id": "clid_01ABcDeFgHiJkLmNoPqRsTuV"}'
```

Swap in the customer's user profile ID in the path and your app's client ID in `oauth_app_id`. The call ends every connection of your app on that profile and returns `revoked_connection_ids`, which is empty if none was active.